A recipe-import app has two code paths for letting Claude browse cooking sites: a quick one that leans on the SDK's built-in loop and a custom one for bulk imports. Its test suite compares transcripts, and the developer wonders whether held-back actions need two different expected values.

One expected value covers both. With the browser toolset (beta, in the Python and TypeScript SDKs), the tool runner and a correctly written manual loop give Claude the same answer for calls skipped after a failure in the same turn. That answer is an error `tool_result` carrying the call's `toolset_name` and the required text:

```python
{
    "type": "tool_result",
    "tool_use_id": call.id,
    "toolset_name": call.toolset_name,
    "content": "Not executed: an earlier action in this turn failed.",
    "is_error": True,
}
```

The difference is who produces it. The tool runner sends this answer for you, while the custom path has to build it.